Sofia's developers want the tools their company has connected in claude.ai to be usable when Claude works on company-run machines. Guessing from its name, she drafts a firewall request for `mcp-proxy.anthropic.com`. She operates a Claude Code self-hosted environment, the public beta on Team and Enterprise plans in which cloud sessions run on runners inside her own network.

The request is unnecessary, because self-hosted sessions don't use `mcp-proxy.anthropic.com`. The organization's claude.ai connectors reach sessions through `api.anthropic.com`, provided connector delivery is enabled for the organization. Without a self-hosted Agent Proxy, that host is already required on port 443 for the runner control plane and model inference, so it should be on her allowlist already. Sofia can withdraw the request and confirm instead that connector delivery is enabled.